# Nothing Found Versus No Data in a Business Pulse

A Business Pulse report can come up empty in two ways: a check finds nothing to flag, or a connector (the link to an outside tool) returns no data. The `output_template.md` file of the business-pulse skill, part of Anthropic's Small Business plugin in the `anthropics/knowledge-work-plugins` GitHub repository, treats these cases differently.

| Situation | What the template calls for |
|---|---|
| No failed, pending or large transactions in Revenue & Sales | Write "No unusual transactions this week." |
| No deals gone cold, slipped or stalled in Pipeline | Write "No deals flagged this week." |
| Nothing needing attention in the Watch List | Write "No urgent threads detected." |
| PayPal or Square not connected | Omit those totals |
| A connector returned no data | Omit its part of the report, leaving no empty header |

The template gives a reason for the Watch List wording: stating it explicitly lets the owner know the check ran. When items do exist, each one shows a sender or source and a one-line summary.

A quiet week leaves the headline figures in place. Revenue & Sales still compares 7-day settlements with the prior 7 days. Pipeline still reports weighted pipeline and its week-over-week change, coverage as a multiple of the monthly target, closed-won deals this week and new deals created.

A connector that returned nothing is the only permitted ground for dropping a part of the report, and the remaining parts keep their order. The gap is recorded in the Appendix, which lists unavailable sources with a reason, for example "Gmail — auth error" or "Zoho Desk — not connected". The Appendix also names the connectors that did return data, the date window, and any TODO thresholds still at their defaults.